"Exempt the tunnel client" is an inspection choice for a Claude Enterprise MCP tunnel behind a forward proxy that intercepts TLS. It hides the connect token, leaving the forward proxy able to see only the setup component's requests and its setup token. There are two costs. Two hostnames need an exemption, and Tenant Restrictions don't apply to the exempt connections, which carry no Tenant Restrictions header.